The `tools` list of a Claude Managed Agents (beta) agent can put two toolsets on `auto` and still exempt one tool. In this Python SDK call, the server evaluates calls for the agent toolset and for the `github` MCP toolset, whereas `bash` calls wait for approval under `always_ask`. The `mcp_server_name` must match a `name` in `mcp_servers`.

```python
agent = client.beta.agents.create(
    name="Ops Agent",
    model="claude-opus-5-6",
    mcp_servers=[
        {"type": "url", "name": "github", "url": "https://mcp.example.com/github"},
    ],
    tools=[
        {
            "type": "agent_toolset_20260401",
            "default_config": {"permission_policy": {"type": "auto"}},
            "configs": [
                {"name": "bash", "permission_policy": {"type": "always_ask"}},
            ],
        },
        {
            "type": "mcp_toolset",
            "mcp_server_name": "github",
            "default_config": {"permission_policy": {"type": "auto"}},
        },
    ],
)
```